**I've got my Zoom Video SDK frames converted to QImage in the frame callback. I figured I can just call `updateFrame` on my Qt widget right there. Is that how it's done?**

Not in the Linux Qt example from the Zoom plugin, a partner-built plugin in Anthropic's knowledge-work-plugins repository. That example does not call the widget directly from `onRawDataFrameReceived`. It wraps the call in `QMetaObject::invokeMethod` with `Qt::QueuedConnection`, so the update passes through Qt's event system and runs on the Qt main thread, which makes the UI update thread-safe:

```cpp
QMetaObject::invokeMethod(m_videoWidget, [this, frame]() {
    m_videoWidget->updateFrame(frame);
}, Qt::QueuedConnection);
```

Here `m_videoWidget` is a `QtVideoWidget*` held by the callback class, and `frame` is the converted `QImage`, captured by the lambda.